**Client-side image cap with headroom**

A client-side cap strips images from user turns once a limit is crossed. On preserved-thinking models in the Claude API, such as Claude Fable 5.2, use one only when it is unavoidable, because `thinking` blocks are checked against earlier messages. What the cap strips should be a deterministic function of the append-only history. It should strip down to the cap minus a headroom, so a crossing happens once every N images instead of on every request. Each crossing is still an edit and costs the reasoning after it.